**`query` in the Claude Agent SDK**

`query` is the main entry point of the Claude Agent SDK, available in both Python and TypeScript. Calling it creates the agentic loop, the cycle in which Claude works through a task. Its return value is an async iterator, so messages stream to your code while Claude is still working. Python code consumes the iterator with `async for`, and TypeScript code consumes it with `for await`.

```python
# Python, inside an async function
async for message in query(prompt="Review utils.py for bugs that would cause crashes. Fix any issues you find."):
    print(message)
```